The `data` array in a List Plugin Marketplaces response from the Claude API holds plugin marketplace objects, each with ten fields: `id`, `created_at`, `default_installation_preference`, `last_sync_ended_at`, `last_sync_read_sha`, `name`, `owner`, `source`, `sync_status` and `type`. The value of `type` is always `"plugin_marketplace"`. The endpoint, `GET /v1/organizations/plugin_marketplaces`, is in the Plugins API. Only Claude Enterprise organizations can use that API; it is not available to Claude Platform (Claude Console) organizations or to organizations with HIPAA readiness enabled.